**Truncated response containing an unanswered `mcp_tool_use`: keep or discard?**

*Experienced with the Messages API, less so with async tools. I handle `pause_turn` by resending the response. Same treatment when output runs out and `stop_reason` is `max_tokens`?*

No, drop it. When a response has a `server_tool_use` or `mcp_tool_use` block with no result, only two stop reasons lead to sending it back: `pause_turn`, where no `user` message follows it, and `tool_use`, where you answer its `tool_use` blocks. For any other value, `max_tokens` included, your application leaves that response out of `messages`.

Prompt caching has one related effect: a late async result sent after a response that you left out can invalidate the cache from the previous result on.